**We have two EFS buckets and I'm ranking failure modes. Which outage threatens live traffic?**

The bucket for Sealed Safety Data (prompts, responses, and model reasoning, encrypted in Anthropic's format). In Enterprise Frontier Safeguards (EFS, in beta), when Anthropic can't write to it, requests to the workspace continue through a grace period of up to 24 hours. After that, Anthropic might refuse them.

The bucket for Transcripts and Safety Correspondence (Safety Cases, Safety Notices, and your Safety Case Responses) fails more quietly. On Claude Platform and Claude Platform on AWS, a failure of that storage alone doesn't block requests. The cost is delivery: no Transcripts or Safety Cases arrive there while Anthropic can't write to it. Successful API calls therefore don't prove that either bucket is healthy.